**Raw and scrubbed eval scores**

Raw and scrubbed scores are two figures reported together when an eval of a Claude-powered app contains anomalous zeros. The raw score includes those zeros, and the scrubbed score is what remains after a scrub predicate filters them out. An example predicate matches attempts that completed with score 0 at a wall-clock time and request count far below the task's normal floor. The predicate is decided before any scores exist.